**How to prepare an unauthenticated MCP server and its client for sessionless operation**

This checklist follows SEP-2567 (created 2026-03-11), which removes sessions from the Model Context Protocol. State that spans tool calls is named by a state handle, a string that a creation tool such as `create_basket()` returns and later tools accept.

1. **Treat the server guidance on handles as advice.** It is non-normative. MCP has no handle feature, only a tool-design pattern, and a server is free to shape handles to its domain. Steps 2 and 3 are recommendations.

2. **Generate handles that are hard to guess.** With no authentication, the handle necessarily works as a bearer token. SEP-2567 recommends at least 128 bits of cryptographically secure entropy and a bounded lifetime.

3. **Consider cleanup tools.** With `destroy_*(handle)` a model can release resources, and with `list_*()` it can recover after losing track of what it created. Both are optional.

4. **Preserve handles in the client.** The client sees only an ordinary string in a tool result. Its main job is to make that string survive context compaction, since a handle that falls in the discarded part of a summarized conversation leaves the state orphaned. A client that already tracks tool-call results across compaction boundaries has this covered.

5. **Check request IDs.** This one is a MUST NOT rule: a sender must not issue a JSON-RPC request whose `id` equals that of another request it sent and is still awaiting a response for. It replaces the earlier ban on reusing an `id` within the same session. The MCP TypeScript and Python SDKs satisfy it with a monotonically increasing counter per client object. The rule comes from MCP, as JSON-RPC 2.0 only requires the receiver to echo the `id`.